**A restarted worker forgets its overrides**

A craft brewery's batch-planning agent starts each job with custom request settings held in a worker's memory. After a crash, the worker comes back with default settings, picks up the saved response ID, and gets a 400 on the next turn.

The agent uses message threads on the Claude API (beta header `message-threads-2026-08-12`), where the server stores the conversation between turns. Certain request fields are fixed for a thread, and the API checks later requests against a stored fingerprint of them. A differing value produces `thread_fingerprint_mismatch`, and the error message names the fields involved. To resume, save the original values next to the response `id` and send them unchanged on every turn. If the new value is actually wanted, begin a new thread: send the full conversation with `"thread": {"type": "create"}`. The rejected request used no tokens and left the thread untouched.